**Where an MCP meeting's agenda and notes end up**

Within 48 hours of a Model Context Protocol (MCP) Working Group or Interest Group meeting, its notes have to be published, and they belong in the discussion that carried the agenda. That discussion should sit in the Meeting Notes category of the modelcontextprotocol repository's GitHub Discussions, holding either the full agenda or a link to it. Making the agenda public is mandatory. The rule that ties agenda and notes to one thread is part of SEP-2149, the group governance Specification Enhancement Proposal created 2025-01-15, whose status is Final.